Wait until the unused credentials are revoked before you return an Argo CD deployment of a Claude Enterprise MCP tunnel to its usual configuration. The last step of a domain or ID correction undoes two changes made at the beginning. One was disabling the feature that deploys every edit as soon as it is made, which is automated sync. The other was setting a value to `false` after noting what it had been, and that value is `setup.skip`. Restore both to finish the correction.